**An environment for an agent without outbound network needs**

When a Claude Managed Agents agent does its work without reaching outside hosts, such as running date arithmetic in bash, its tool container (the environment) can use limited networking. The Claude Cookbook's Python example expresses this as `"networking": {"type": "limited"}` inside an `anthropic_cloud` config and passes it to the beta method `client.beta.environments.create`, with `BETAS` as the application's beta values:

```python
config = {
    "type": "anthropic_cloud",
    "networking": {"type": "limited"},
}
environment = client.beta.environments.create(
    name="otel-cookbook", config=config, betas=BETAS
)
```